**Q: Does the `creating-financial-models` skill favor checking a valuation with more than one method? I assumed it did.**

Your assumption holds. The first valuation principle in `creating-financial-models`, a custom skill in Anthropic's claude-cookbooks repository, is to use multiple valuation methods for triangulation. Four more principles accompany it. The skill calls for applying appropriate risk adjustments and for considering market comparables. It also says to validate the valuation against trading multiples, and to document key assumptions clearly. Together these five make up the valuation principles among the skill's best practices.